A backend developer at an online retailer, Amara, has built a small service to receive callbacks. She wants to register it for her Anthropic organization and then see everything registered there so far.

The Anthropic TypeScript SDK calls such a registration an organization webhook endpoint and manages it through the beta resource `client.beta.organization.webhooks`. Amara needs `create` and `list`, each of which takes just an object of request parameters:

```ts
const endpoint = await client.beta.organization.webhooks.create({ ...params });
const endpoints = await client.beta.organization.webhooks.list({ ...params });
```

`create` sends POST /v1/organizations/webhooks and returns a `BetaNewOrganizationWebhookEndpoint`, a different type from the `BetaOrganizationWebhookEndpoint` that `retrieve` and `update` return. `list` sends GET /v1/organizations/webhooks and returns a `BetaOrganizationWebhookEndpointsPage`, a name that ends in `Page` rather than `PageCursor`.